**Local MCP servers in a Claude Desktop on 3P export**

A Claude Desktop on third-party (3P) export, which saves a user's data to a zip file for a new device, moves the local MCP servers that the user added, as long as the organization allows them. The values of the servers' environment variables don't move. The user enters those values again on the new device, and until then a server might not work, or might run without a limit that was set in a variable.